Token use looks too high at a chess-coaching site. Its game-review agent gets two kinds of requests, a single game or a player's whole archive, and its instructions say to start a multi-agent batch job for every request.

That instruction is the thing to fix. In Claude Managed Agents (beta), an agent with dynamic workflows needs a system-prompt line saying when to start a workflow run, and the line should not be unconditional. Every agent in a run uses tokens, so runs should be kept for tasks that need them, such as work with hundreds of pieces.

```text
Before: Always start a workflow run to review games.
After:  Start a workflow run only when asked to review hundreds of games.
        Review a single game yourself.
```

Deleting the line is not the remedy while workflows are on. If archive reviews were dropped and the agent became simple, `workflows: {"type": "disabled"}` would fit.